# Troubleshooting: sub-agent wiring in the Claude Agent SDK for Python

**Situation:** you defined a sub-agent, and delegation or its tool access is not working as planned.

The main agent is the one that you reach through `client.query()`. A sub-agent is a worker of the main agent, spawned via the `Task` tool with isolated context. Compare your setup with this one, where `my_server` is an MCP server built with `create_sdk_mcp_server` that contains a tool named `tool_name`:

```python
from claude_agent_sdk import AgentDefinition, ClaudeAgentOptions

researcher = AgentDefinition(
    description="Delegate to me for research questions",
    prompt="You are a research analyst. Given a question, ...",
    tools=["mcp__myserver__tool_name"],
    model="haiku",
)

options = ClaudeAgentOptions(
    mcp_servers={"myserver": my_server},
    allowed_tools=["mcp__myserver__tool_name", "Task"],
    agents={"researcher": researcher},
)
```

**Check 1: is the sub-agent registered?** An `AgentDefinition` reaches the agent by name through the `agents` option, as in `agents={"researcher": researcher}`.

**Check 2: is `"Task"` in `allowed_tools`?** Sub-agents are spawned through that tool, and Anthropic's Agent SDK workshop example lists it next to the custom tools.

**Check 3: does `description` say when to delegate?** That field tells the orchestrator, meaning the main agent, when to hand work over. The sub-agent's own instructions belong in `prompt`.

**Check 4: are tool names written in full?** Bundled tools are named `mcp__<server_key>__<tool_name>`. The middle part is the key of the `mcp_servers` dict, so changing that key changes the tool names that you list.

**Check 5: does the sub-agent's `tools` list include what it needs?** That list is the sub-agent's own allowlist and takes the same full names as `allowed_tools`.

The `model` field is an optional override, so leaving it out is not a mistake.